**Questions and answers on the commands of the `privacy-legal` plugin**

*How many skills does the Claude for Legal `privacy-legal` plugin have?*
Eight, and every one has a matching command:

```
/privacy-legal:cold-start-interview
/privacy-legal:use-case-triage [activity]
/privacy-legal:dpa-review [file]
/privacy-legal:dsar-response
/privacy-legal:pia-generation [feature]
/privacy-legal:reg-gap-analysis [regulation]
/privacy-legal:policy-monitor
/privacy-legal:matter-workspace
```

In these names, DPA means data processing agreement, DSAR means data subject access request, and PIA means privacy impact assessment.

*Which command says whether an activity needs a PIA?*
`use-case-triage` does. It places a new feature or processing activity in one of four categories: PROCEED, PIA REQUIRED, DPIA MANDATORY (a DPIA is a data protection impact assessment) or STOP. The skill checks for policy conflicts and provides handoffs. Along with the classification, the user receives a conditions table, a lawful basis question and an offer to kick off the PIA without leaving the conversation.

*What handles a new regulation?*
`reg-gap-analysis` compares the regulation with current policy and practice, then produces a remediation plan.

*What catches practice moving away from written policy?*
`policy-monitor` runs a weekly sweep, crawling outputs for drift and drafting updates to the policy language. It can also answer a direct query about a proposed new practice.

*Does every team need `matter-workspace`?*
No. It is meant only for multi-client private practice. It accepts new, list, switch, close and none, and it keeps each client or matter isolated so that context does not leak across them.